**Hosted browser: what the provider controls**

A hosted browser is one that a browser service runs for you, and with the beta browser toolset in the Claude Python and TypeScript SDKs it shifts two controls to the provider: egress (outbound network connections) and host isolation. Your egress policy has no effect there. That leaves the driver's request hook as your sole check on requests the browser makes, so learn what the browser's network is able to reach. A provider that records sessions holds an additional copy of everything Claude saw and typed, kept under that provider's retention terms.